`failed` is a per-turn boolean in Anthropic's example of running the beta browser toolset without the tool runner. It starts false for each Claude response. The calls run one after another, and each block that the driver returns is checked for `is_error`. The TypeScript SDK lines are:

```typescript
const result = await browser.toolResult(call);
failed = result.is_error === true;
results.push(result);
```

Once `failed` is true, the turn's remaining calls get the answer "Not executed: an earlier action in this turn failed." in place of running.